**The Cowork Equity research, Private equity, and Wealth management plugins**

The Equity research plugin in Anthropic's Cowork parses earnings transcripts, updates financial models with new guidance, and drafts research notes. The Private equity plugin supports deal sourcing and diligence by reviewing large document sets, extracting standardized financial data, modeling scenarios, and scoring opportunities against investment criteria. The Wealth management plugin helps advisors analyze portfolios, identify drift and tax exposure, and generate rebalancing recommendations at scale.